Lena has a thread ID saved from an earlier run of her research agent and wants to read that thread's history. She tries to build a URL from the thread ID alone and finds there is a second slot in the path that she has not filled.

The List Session Thread Events endpoint of Claude Managed Agents on Amazon Bedrock, a beta API, needs two path parameters, and both are strings. The first, `session_id`, is the unique identifier of the session that the thread belongs to. The second, `thread_id`, is the ID of the thread whose events should be listed. They sit in the path in that order:

```
GET /anthropic/v1/sessions/{session_id}/threads/{thread_id}/events
```

Lena changes her job records to store the session ID next to each thread ID. In a shell script she keeps them in two variables and requests `/anthropic/v1/sessions/$SESSION_ID/threads/$THREAD_ID/events`.